**Does WithOptions mutate my client?**

*I called `client.WithOptions(...)` in the Claude C# SDK to switch the workspace header, ignored what it returned, and carried on using `client`. That updates it in place, no?*

No. `WithOptions` makes a copy of the `AnthropicClient` with the options you return, and the original client is unchanged. To send Claude API requests with the new headers, keep the copy and call through it:

```csharp
var otherWorkspace = client.WithOptions(options => options with
{
    ExtraHeaders = new Dictionary<string, string> { ["anthropic-workspace-id"] = "wrkspc_other" },
});

var message = await otherWorkspace.Messages.Create(new MessageCreateParams
{
    Model = "claude-opus-5-6",
    MaxTokens = 1024,
    Messages = [new UserMessageParam { Content = "Hello" }],
});
```

`ExtraHeaders` lists headers that go out on every request from that copy. Calls made through `client` keep the headers they had before.